Purchased credits on a personal Claude account are treated according to where they were bought when the account migrates to a Team or Enterprise organization. Credits bought directly from Anthropic are refunded. Credits bought inside the Claude mobile apps are not refunded. A person who bought credits through both channels therefore gets money back only for the direct purchases.